**On-call runbook: triaging a Claude API alert in a Python service**

This entry applies to services that call the Claude API through the Anthropic Python SDK. Begin with the exception class in the log. Every class involved descends from `anthropic.APIError`, which covers both failed connections and 4xx or 5xx responses.

*The log shows `APIConnectionError`.* The SDK could not reach the API, or the request timed out. The underlying exception is attached as `__cause__`, so look there for what broke.

*The log shows `APITimeoutError`.* The request ran out of time. This class is a subclass of `APIConnectionError`, so a handler for the parent catches it too, and a dedicated timeout handler has to come first.

*The log shows `APIStatusError`.* The API answered with an error response. Read the status from `status_code`. The raw `httpx2.Response`, headers included, is in `response`.

```python
import anthropic

client = anthropic.Anthropic()
try:
    message = client.messages.create(
        max_tokens=1024,
        messages=[{"role": "user", "content": "Health check"}],
        model="claude-opus-5-6",
    )
    print("ok", message._request_id)
except anthropic.APITimeoutError:
    print("timed out")
except anthropic.APIConnectionError as err:
    print("unreachable:", err.__cause__)
except anthropic.APIStatusError as err:
    print("status", err.status_code, err.response.headers)
```

*The call returned, but the request needs reporting to Anthropic.* Put the request ID in the report. `client.messages.create()`, like most methods of the SDK, returns an object whose `_request_id` property is set from the `request-id` response header, with values shaped like `req_018EeWyXxfu5pfWkrYcMdjWG`. The snippet prints it on success so that the ID is already in the log when someone needs it.